Customers of an aquarium-care assistant wait a long time before advice on cloudy water is finished. The developer has collected articles about response speed and still has a slow product.

For this job the `claude-api` skill offers a latency optimization workflow, reached with:

```
/claude-api latency-optimize
```

Its subject is cutting the time per completed task in an application built on the Claude API. It acts on what the developer asks for and does not summarize its own guidance back. The intended outcome is either a shorter wait that the developer can trust or a straight answer to the question asked. A general document about latency is not the goal. Trust has a specific meaning here: the project's eval, its quality test, shows that answers held up, and a measurement shows that the wait fell on this workload.